**Three Ways to Upload a Claude Skill, Compared**

Skills are custom instructions, written in a SKILL.md file, that extend what Claude can do for specific tasks or domains. Anthropic's guide "How to create Skills: Key steps, limitations, and examples" (November 19, 2025) describes a different upload route for each of three Claude surfaces.

**Claude.ai (the Claude apps)** takes custom skills through Settings. This route requires a Pro, Max, Ultra, Team or Enterprise plan with code execution enabled. The guide states that skills uploaded here are individual to each user, are not shared across the organization, and cannot be centrally managed by admins.

**Claude Code** relies on the file system. The developer creates a `skills/` directory in the plugin or project root and adds skill folders that contain SKILL.md files, as in `my-project/skills/my-skill/SKILL.md`. Claude discovers and uses these skills automatically when the plugin is installed.

**The Claude Developer Platform** accepts skills through the Skills API at the `/v1/skills` endpoints. The upload is a POST request with the required beta headers, shown in the guide as follows:

```
curl -X POST "https://api.anthropic.com/v1/skills" \
  -H "x-api-key: $ANTHROPIC_API_KEY" \
  -H "anthropic-version: 2023-06-01" \
  -H "anthropic-beta: skills-2025-10-02" \
  -F "display_title=My Skill Name" \
  -F "files[]=@my-skill/SKILL.md;filename=my-skill/SKILL.md"
```

The three routes therefore differ in mechanism. The apps use a settings screen tied to one user, Claude Code uses a folder layout in a plugin or project, and the Developer Platform uses an HTTP request that carries a display title and the skill's file.